Diffit is a plugin listed in the plugins section of the Claude marketplace on claude.com, at the address claude.com/marketplace/plugins/diffit. Directly under its name, the listing carries the tagline "Quality, classroom-ready resources for anything." The entry concerns teaching materials that Diffit generates after a user asks Claude for them, and the page offers an "Add to Claude" link that opens in a new tab.